Documents and source code are two file categories that an agent can work with in Claude Managed Agents (beta). Documents include `.txt` and `.md` files. Source code includes `.py`, `.js`, `.ts`, `.go` and `.rs` files, among others. Both reach the agent by being mounted in the session's sandbox through the `resources` array, as in this Python example:

```python
resources = [
    {"type": "file", "file_id": "file_abc123", "mount_path": "/spec.md"},
    {"type": "file", "file_id": "file_def456", "mount_path": "/src/server.ts"},
]
```